**Side tasks are bloating my Claude Code conversation. Fix?**

Hand them to subagents. A Claude Code subagent offloads work to an isolated context: it runs its own loop apart from your main session and returns a summary. Either you or Claude can spawn one on demand.

A subagent starts with a fresh context that includes its own system prompt, the full content of skills listed in its `skills:` field, CLAUDE.md and git status, and whatever the lead agent passes in the prompt. There are exceptions. The built-in Explore and Plan agents start without CLAUDE.md and git status, and a definition that sets `omitClaudeMd` skips the user, project and local CLAUDE.md files. A fork instead loads the parent's conversation so far, system prompt and tools. Subagents suit work that doesn't need your full conversation context.